A museum's lone sysadmin stores a marker in a text file after each export of Claude organization events. She is writing a shell script to fetch only what came after that marker, and she wonders whether next week's key replacement will invalidate it.

An incremental read of the Compliance API Activity Feed is a GET request with `before_id` set to the `first_id` of an earlier response:

```bash
# before_id is the first_id from a previous response
curl --fail-with-body -sS -G \
  "https://api.anthropic.com/v1/compliance/activities" \
  -H "x-api-key: $ANTHROPIC_COMPLIANCE_ACCESS_KEY" \
  -H "anthropic-version: 2026-10-21" \
  --data-urlencode "limit=5000" \
  --data-urlencode "before_id=activity_01DeFgHjKmNpQrStUvWxYzAb"
```

`limit=5000` is the maximum page size, and the key needs the `read:compliance_activities` scope. Her marker is safe, because Activity Feed cursors survive key rotation. The script keeps paging until `has_more` is `false` before it overwrites the file.